Engineers using a firmware debugging assistant sometimes want it to investigate exhaustively and sometimes want a quick reply. The developer rewrites the system prompt at each switch, which changes the cached prefix of a long session.

On the Claude API, mid-conversation system messages solve this. Anthropic's orchestration mode example (Python SDK, `claude-opus-5-6`) builds a session-level switch for delegating to parallel subagents. The mode is not an API parameter. Every request passes the same `system=SYSTEM_PROMPT`, and mode changes go inside `messages`:

```python
self.messages.append({"role": "user", "content": user_input})
self.messages.append({"role": "system", "content": MODE_EXIT})
```

`MODE_EXIT` holds the text announcing that the mode is off. Because the top-level `system` field never changes, the cached prefix stays intact. Check that your model and platform support mid-conversation system messages, and reserve the mode for work worth its multiplied token usage.